Java's checked exceptions, widely considered a mistake in the language and omitted from Kotlin for that reason, are not used by the Anthropic Java SDK. Handling them is verbose. They also push error handling to the wrong level of abstraction, where nothing can be done about the error. Two further drawbacks stem from the function coloring problem: checked exceptions are tedious to propagate, and they don't work well with lambdas.